# Decision guide: is a change ready to run under the single-agent-loop skill?

Before Claude merges, folds or converts a subagent to a tool with Anthropic's single-agent-loop skill (single-agent-loop-kit repository), these questions decide whether the work can proceed.

**Is it one change?** If not, split it. The skill permits one change per eval run, because with two at once nobody can tell which moved the score.

**Does every affected chain have a task?** A chain is a set of agents that run together in production. The eval needs a task for each chain that includes the agents being changed. Check with:

```text
scripts/chain_coverage.py <traces> <flow dir> baseline
```

This dependency-free Python 3 script lists each set with its covering tasks and fails when one has none. Its sibling, `scripts/coupling_map.py traces.jsonl`, shows which subagents carry the traffic and which always run together. A chain without a task blocks the change, with no way round it.

**Does that task grade the end of the chain?** The script does not answer this. Claude reads the task to find out.

**Are other expected breaks covered?** The break map lists a lost rule, a shortcut, a wrong pick and an unwanted write, and the tasks that would notice each. A gap here is the person's call. Claude recommends adding the task first. If the person goes ahead anyway, the gap goes in `change.md`, and the check-in says the result says nothing about that break.

**Has the spend been stated?** Claude gives the size as tasks times reps and a token estimate from `scripts/estimate.py`, with its basis and how far to trust it, and shows it against actual use afterwards. Tokens become money only if the person supplies prices. Claude also notes that its own reading and editing usage, which the skill cannot measure, is excluded.